Finding which granular OAuth scope belongs to a given Zoom API endpoint means looking up an endpoint-to-scope mapping, and Zoom publishes one at developers.zoom.us/docs/integrations/oauth-scopes-granular/. A version drawn from that page ships with the Zoom plugin, a Claude plugin for planning, building and debugging Zoom integrations. In the GitHub repository anthropics/knowledge-work-plugins, the plugin sits under `partner-built/zoom-plugin`, and the mapping is its OAuth skill's reference file, `skills/oauth/references/granular-scopes.md`.